# Code review: a Python Agent SDK commit agent

The pull request adds an agent, written with the Claude Agent SDK for Python, that follows the team's own commit format. It was submitted with these options:

```python
options = ClaudeAgentOptions(
    system_prompt={
        "type": "preset",
        "preset": "claude_code",
        "append": "Write commit messages as: <ticket id>: <summary>. Add no trailers.",
    },
    allowed_tools=["Bash(git commit *)", "Bash(git diff --staged)"],
)
```

**Comment 1: built-in git guidance is still on.** Claude Code places its commit and pull request instructions in the Bash tool's description. They reach Claude here, and they would do so even with a fully custom system prompt. Set `includeGitInstructions` to `false`, or use `CLAUDE_CODE_DISABLE_GIT_INSTRUCTIONS=1`. Note that either one turns off the git status snapshot too.

**Comment 2: put each switch in the right option.** Settings keys such as `includeGitInstructions` and `attribution` go through the `settings` option, while environment variables go through `env`. If this agent is later ported to TypeScript, remember that `env` there replaces the inherited environment, so `process.env` has to be spread into it.

**Comment 3: one allow entry is unnecessary.** `git diff --staged` is a read-only command, and Claude can run it with no `allowed_tools` entry.

**Suggested revision.** The settings are passed as a JSON string, and the empty `attribution` values remove the `Co-Authored-By` trailer and the pull request footer:

```python
from claude_agent_sdk import ClaudeAgentOptions

options = ClaudeAgentOptions(
    system_prompt={
        "type": "preset",
        "preset": "claude_code",
        "append": "Write commit messages as: <ticket id>: <summary>. Add no trailers.",
    },
    settings='{"includeGitInstructions": false, "attribution": {"commit": "", "pr": ""}}',
    allowed_tools=["Bash(git commit *)"],
)
```